**Trace: how the `messages` list changes between Claude Messages API requests**

Two common Python patterns send follow-up requests, and each treats the `messages` list differently. Both are driven by `stop_reason`, the response field that says why Claude stopped.

**Pattern A: a hand-written tool loop appends.** Suppose that a user asks `claude-opus-5-6` about a parcel, and the response stops with `tool_use`, meaning that Claude is calling a tool.

```python
tool_results = execute_tools(response.content)
messages.append({"role": "assistant", "content": response.content})
messages.append({"role": "user", "content": tool_results})
```

Here `execute_tools` is the application's own function. Request 1 holds one message, request 2 holds three, and request 3 holds five, because each `tool_use` stop adds an `assistant` message followed by a `user` message. Every request passes the same `tools`. This basic loop does not support async tools.

**Pattern B: a continuation loop rebuilds.** When a response stops with `max_tokens`, it was cut off at the requested limit.

```python
def get_complete_response(client, prompt, max_attempts=3):
    messages = [{"role": "user", "content": prompt}]
    full_response = ""
    for _ in range(max_attempts):
        response = client.messages.create(
            model="claude-opus-5-6", messages=messages, max_tokens=4096
        )
        full_response += next(
            (block.text for block in response.content if block.type == "text"), ""
        )
        if response.stop_reason != "max_tokens":
            break
        messages = [
            {"role": "user", "content": prompt},
            {"role": "assistant", "content": full_response},
            {"role": "user", "content": "Please continue from where you left off."},
        ]
    return full_response
```

Request 1 holds one message, and requests 2 and 3 hold exactly three each. Only the `assistant` entry grows. The `for` loop caps the work at three requests by default, and any stop reason besides `max_tokens` ends it early. The `next(...)` expression supplies the first text block's text, or `""` if there is no text block.

Pattern B can drop text when a request enables Resumable Messages (beta). Such requests should resume the turn instead.